**Q: Why would a company doing legal work choose Claude on Amazon Bedrock?**

Jeff Reihl, an Executive VP and CTO, gave his company's reasoning in a quotation on Anthropic's "Claude on AWS" page. He said legal use cases require three things: high-quality technical analysis, long context windows for processing detailed documents, and fast outputs. A context window is the amount of text a model can take into account at once. Reihl tied those requirements directly to the decision: "That’s why we’ve chosen Claude on Amazon Bedrock as an important part of our AI strategy." Claude on Amazon Bedrock is the API option in which Claude models are fully managed by AWS.